**`exitCode` from a Claude Code mod's `command.run` hook**

`exitCode` is a field that a Claude Code mod returns from its `command.run` hook to set the exit code of a non-interactive run, such as `claude -p "/standup"` in a shell. The value is an integer from 0 to 255. The command has to be the whole prompt, and the hook has to return without calling `next`. Claude Code ignores the field when `--output-format stream-json` is passed. This JavaScript hook makes the run exit with code 1:

```javascript
on('command.run', { command: 'standup' }, async ($, e) => {
  return { text: 'Summary: ...', exitCode: 1 }
})
```